Arguments from Claude reach a PHP tool as keys of an array, and the answer leaves as a string. That rule shapes tool code for the Claude API PHP SDK's tool runner (beta), the helper that executes tools and returns their results to Claude. A product of two inputs gets a `(string)` cast before it is returned, and a record with several fields gets serialized by `json_encode([...])`. The closure that follows this contract is the `run` argument of `BetaRunnableTool`.

```php
run: fn (array $input): string => (string) ($input['width'] * $input['height']),
```

```php
run: fn (array $input): string => json_encode([
    'city' => $input['location'],
    'condition' => 'Sunny',
]),
```